The thinking-token-count beta provides estimated tokens in thinking block deltas when streaming, and the Anthropic Go SDK added it in version 1.45.0 on 2026-05-21. Shortly before, version 1.43.0 (2026-05-13) had added the cache diagnostics beta. Version 1.52.0 (2026-06-24) later gave the Go client support for `system.message` streaming events.